`"FinalTranscript"` is the `message_type` value that the example `AssemblyAIClient` class acts on in the Zoom plugin's Linux transcription bot guide (anthropics/knowledge-work-plugins). Every WebSocket message from AssemblyAI is parsed as JSON, and other message types get no handling. For a match, the client reads `text` and `confidence`, prints both, and stores the text with a timestamp in a database.

```cpp
json result = json::parse(message);
if (result["message_type"] == "FinalTranscript") {
    std::string text = result["text"];
    float confidence = result["confidence"];
    std::cout << "[TRANSCRIPT] " << text << " (confidence: " << confidence << ")" << std::endl;
    save_to_database(text, timestamp);
}
```